Scope levels in Zoom OAuth determine who is able to authorize a scope, according to the zoom-oauth skill in the partner-built Zoom plugin (anthropics/knowledge-work-plugins). A scope with no suffix is user-level, and any user can authorize it. One ending in `:admin` requires an admin role. One ending in `:master` requires the account owner, in the multi-account case.